**Q: Bedrock + Claude Managed Agents: can I use an advisor model? Which `multiagent` type?**

No advisor, and the type has to be `coordinator`. Multiagent orchestration in Claude Managed Agents is in beta on Amazon Bedrock, but the `multiagent` block of an agent's definition accepts only that one type there.

Two things are therefore unavailable on Bedrock. One is advisor models, which a session's primary thread would otherwise consult mid-turn for guidance. The other is the `multiagent_20261001` type, which lets an agent use subagents, dynamic workflows and an advisor together. A definition containing this block can't be used on Bedrock:

```json
{
  "multiagent": { "type": "multiagent_20261001" }
}
```